`after_id` and `before_id` are the two optional cursor parameters of the Claude API's List Workspaces endpoint (`GET /v1/organizations/workspaces`). Each is a string holding an object's ID. With `after_id`, the response is the page of results immediately after that object; with `before_id`, it is the page immediately before. One exception applies: `before_id` isn't accepted when the request also uses the `user_profile_ids[]` filter.